**I've only allowlisted `github.com` in srt, so data can't leak out. Am I missing anything?**

You are. The Anthropic Sandbox Runtime (srt) README warns that exfiltration vectors, meaning routes for sending data out, may exist even with domain allowlists, and `github.com` is its example: allowing that domain lets a process push to any repository. A custom MITM proxy, one that sits in the middle of the traffic as mitmproxy does, can inspect and filter specific API calls to prevent this, provided certificates are set up properly. The README also notes that custom proxy configuration is not yet supported in the new configuration format and will be added in a future release.